A missing company form does not prevent an 8D corrective action report from being drafted in the Claude for Manufacturing plugin. The fallback is the standard eight-discipline structure, accompanied by a flag telling the reader that the plant's controlled template could not be used because it was unavailable. The skill responsible for this fallback is `root-cause-capa`, which investigates defects and writes the 8D.